Too many cards pile up in the middle lane of a support team's wall, and the team lead also wants a second view showing only some of the work, split by person. The board entity in Canopy covers both wishes. Canopy is a JIRA-like app specified in `prompts/canopy/BUILD_PLAN.md` in Anthropic's archived anthropics/riv2025-long-horizon-coding-agent-demo repository.

A project can have multiple boards, with the default name "Board". Each column has a `statusCategory` (`todo`, `in_progress` or `done`), a `sortOrder`, an optional header `color` and an optional `wipLimit`, the work-in-progress limit that suits the crowded lane. For the second view, a board takes an optional `filterQuery`, a JQL-like filter. Its `swimlaneBy` setting is `none`, `assignee`, `epic` or `priority`, and `assignee` gives the split by person.